When some employees cannot log in to Claude or Claude Console after their organization makes single sign-on mandatory, one known cause is a missing or incorrect assignment to the Anthropic app in the Identity Provider, such as Okta or Google Workspace. This can happen on Team plans, Enterprise plans and Console organizations. The change that exposes the problem is SSO enforcement, switched on with the "Require SSO for Claude" or "Require SSO for Console" toggle.